Testing his onboarding assistant, Samir asks it which repositories he has. The tool runs and the data arrives, but his app shows that data straight to the user, with no written answer from Claude.

His application, built on the Model Context Protocol (MCP), stops one round too early. After a tool runs, the MCP server returns a `CallToolResult` to the MCP client, the bridge inside Samir's application server. The client passes the tool result to the application server, and the server's next job is to send it to Claude as part of a follow-up message. At that point Claude has the information it needs and formulates a response such as "Your repositories are...". That final answer travels back through the application server to the user. Samir adds the follow-up message to Claude and displays Claude's reply.